**Q: Our team runs on Amazon Bedrock. What's different about Claude Managed Agents memory stores there compared with the Claude API?**

Three things, and the feature is in beta on both platforms.

First, access. On the Claude API, an attached memory store shows up as a directory in the session's sandbox and the agent uses file tools on it. On Bedrock, the agent instead reaches the store through memory tools that the service runs, with no mounted directory.

Second, the beta header. Memory store requests on Bedrock use `managed-agents-2026-04-01` only. Don't send `agent-memory-2026-07-22`, the header that memory store calls use on the other platforms.

Third, setup. Follow AWS's documentation to configure memory stores on Bedrock.